When you are developing a Claude Code plugin and want its whole eval suite to run against it, change into the plugin's root directory and pass that directory as the target. Each case in the plugin's eval directory then executes with the plugin loaded. The usual command is `claude plugin eval .`, available from Claude Code v2.1.269. An omitted target falls back to the current directory as a path:

```bash
claude plugin eval
```